`balance_factor` is the field that sets the direction of a TRES Finance rollup rule, a rule that claims the sub-transactions matching its filters. `balance_factor = -1` means OUTFLOW, and `+1` means INFLOW. The `tres-rollup-review` skill, which checks such rules as part of the TRES Finance plugin for Claude Code, warns that if this mapping is wrong, every direction check is backwards.